**Q: I'm starting my first Zoom Video SDK for Web app. Is there a set order I have to call things in?**

Yes. The Video SDK for Web architecture guide, part of the video-sdk skill in the partner-built Zoom plugin in Anthropic's knowledge-work-plugins repository, calls the lifecycle strict: Create client → Init → Join → Get Stream. Only after those four steps do you use features and listen to events.

```javascript
const client = ZoomVideo.createClient();
await client.init('en-US', 'Global', { patchJsMedia: true });
await client.join(topic, signature, userName, password);
const stream = client.getMediaStream();
await stream.startVideo();
```

The client is the entry point for the whole SDK, and the stream is the object that holds media methods such as `startVideo()` and `startAudio()`. Event handlers are registered on the client with `client.on('event', handler)`.